During code review, Nadia spots two lines in a junior colleague's pull request for their catering-order connector, which is about to ship to real customers using Claude:

```ts
let callSeq = 0;
// inside the tool handler
const seq = ++callSeq;
```

This TypeScript counter feeds the election key for MCP App instance supersession. That key is the `{createdAt, seq}` pair that the server returns in the tool result's `structuredContent`, so that widget copies can work out which is newest and the older ones can disable themselves.

Nadia asks for a change. A per-process counter like `++callSeq` works for a demo, but a production server should derive the key from something durable. Two suitable choices are a database row ID and a version number on the underlying record. Their catering orders already carry a version number, so her colleague can derive the key from that.